**Q: In the Claude Desktop Setup window, how do I say "no hosts allowed" rather than just leaving a list blank? Also, what happens if I mistype `sshTransport`?**

For third-party (3P) deployments, Claude Desktop v2.37337.1 (2026-10-13) handled both. It added a choice of "Not set" or "Allow none" to the `coworkEgressAllowedHosts` and `sshHostAllowlist` (beta) lists when they are empty in the Setup window. Pick "Allow none" to save and export an empty list.

On the typo: the release changed `sshTransport` (beta) on every platform so that a value that cannot be read, such as a misspelling, counts as `builtin` instead of the default engine.